**A colleague mentioned deep links and assertions in the Grafana plugin for Claude. Are those really in there, and what are the tools called?**

Your colleague is right. The tool list of the Grafana MCP Server, a plugin in the Claude marketplace on claude.com, includes `generate_deeplink` and `get_assertions`. The first is named for generating a deep link and writes "deeplink" as one word. The second is named for retrieving assertions and uses the plural. Neither topic is named in the plugin's one-line description, which reads "An MCP server giving access to Grafana dashboards, datasources, alerting, and more", but both tools appear in the list alongside others such as `get_alert_group` and `get_dashboard_by_uid`.